**Session-only versus default model choice in Claude Code**

Whether picking a model affects one session or all new ones depends on the Claude Code version. From 2.1.153, a selection is saved as the default for new sessions, and the `s` key limits the switch to the current session. The earlier release 2.1.144 worked the opposite way: a pick applied only to the session in hand, and the `d` key stored a default. Both behaviors belong to the picker opened by `/model`.